`exclude_dynamic_sections` is an optional boolean on `SystemPromptPreset`, the Python Agent SDK type that selects Claude Code's preset system prompt. It moves per-user context, such as the auto memory location, out of the system prompt and into the first user message. The benefit is better prompt-cache reuse across users and machines.

```python
from claude_agent_sdk import ClaudeAgentOptions

options = ClaudeAgentOptions(
    system_prompt={
        "type": "preset",
        "preset": "claude_code",
        "exclude_dynamic_sections": True,
    },
)
```